A startup founder has been exploring her codebase with Claude Code and is about to begin a different piece of work. She wants to choose for herself which facts come along, and she wants nothing else to carry over.

The `/clear` command starts a new session. She writes down what matters and starts clean. Anthropic's April 15, 2026 session management guide gives this sample brief, covering the goal, constraint, files and ruled-out approach:

```
we're refactoring the auth middleware, the constraint is X, the files that matter are A and B, we've ruled out approach Y
```

This is more work than `/compact`, where the model writes the summary, but the resulting context is what she decided was relevant. The guide suggests `/clear` for a genuinely new task: it gives zero context rot (performance decline as context grows) and control over exactly what carries forward.